Separating a change in price from a change in quantity held means setting Previous Fiat Value against the current value. The TRES Finance plugin for Claude Code asks Claude to make that comparison, and also to name the five largest gainers (by Amount Change (T) or Fiat Value Change ($)), the five largest decliners, any asset fully withdrawn or sold down to zero, and any asset that appeared from a previous balance of 0. These steps come on top of the Asset Balances checklist, and the tres-report-analyzer playbook assigns them to the Balance Trends report, `BALANCE_TRENDS`.